A developer at a logistics company, Mei, passes trace identifiers between her Model Context Protocol (MCP) client and server under a key she invented, `trace_id`, in a format of her own. She wants to switch to something other people's tools will recognize.

MCP proposal SEP-414 (created 2025-04-25, Final) names the keys. When OpenTelemetry trace context is propagated through the `_meta` field, the keys are `traceparent`, `tracestate` and `baggage`, and their values follow the W3C Trace Context and W3C Baggage value formats. A `traceparent` entry looks like this:

```json
"_meta": {
  "traceparent": "00-0af7651916cd43dd8448eb211c80319c-00f067aa0ba902b7-01"
}
```

Mei should replace her key with these names and format the values the W3C way. SEP-414 records the design as accepted, so the current MCP specification is where she confirms the binding requirements.